A developer at a solar installation company looks after the Salesforce setup for the sales and service crews. Requests for changes keep arriving, and he asks whether a chat tool for Salesforce is only for people looking up deals or whether it can help with setup work too.

The listing for the Salesforce MCP Server in the Claude marketplace names two audiences. Knowledge workers use this Salesforce connector for tasks such as asking about pipeline and summarizing cases. Builders, the group this developer belongs to, can use it to configure and customize Salesforce. The stated purpose, in the listing's words, is "to move their teams faster than ever." The listing also says that access through the server honors Salesforce security, permissions and governance. He can get it with the "Add to Claude" link on the connector's page on claude.com.